**To keep my personal Claude benchmark fresh, I was going to swap in a new draft paragraph each time I run it. Good idea?**

That would defeat the purpose. A personal benchmark, as taught in Claude Academy's beta course "AI Fluency for Scientists," is a small set of items, each with an input (the material Claude works on) and a description of a passing answer. Each input must stay exactly the same on every run. Once the paragraph differs from one run to the next, the results can't be compared, and comparing results is how you see whether AI is improving at your tasks. Write each input out in full and reuse that identical text each time.